Asking for six hours of support email yields a whole day of it in the email-agent demo's urgent-support action (`anthropics/claude-agent-sdk-demos`). The TypeScript query is `to:support@company.com newer_than:${Math.ceil(hoursBack / 24)}d`, and `Math.ceil` rounds the hours up to complete days: 6 gives `newer_than:1d`, 24 also gives `newer_than:1d`, and 30 gives `newer_than:2d`. The parameter being rounded is `hoursBack`, which belongs to the one-click action template `label_urgent_customer_support`.